A subagent's thread stream, at `/v1/sessions/{session_id}/threads/{thread_id}/stream`, is the only stream that shows a tool call the Claude Managed Agents (beta) server denied for that subagent under the `auto` permission policy. Both the event and the error tool result appear there. Nothing about the denial is cross-posted to the primary thread (the session-level event stream), and the denial doesn't stop the subagent, which keeps running.